An operator who wants to cap the number of custom headers an MCP server accepts, the size of one header or the total size of MCP headers is permitted to do so, and the server SHOULD document the cap. Clients and intermediaries MAY set such limits independently as well, to suit their deployment environment. The permission is given in the implementer note of SEP-2243, created 2026-02-04, which standardizes HTTP headers for Streamable HTTP without fixing a limit itself. Since that SEP is Final and not revised, later changes show up only in the current specification and its changelog.